**`["direct"]`, the default caller list**

`["direct"]` is the value that `allowed_callers` takes when a Claude API tool definition leaves the field out. Under it, a model such as `claude-opus-5-6` is guided to call the tool itself, as in traditional tool use. Programmatic tool calling, where code in a code execution container makes the call, is enabled by writing the field into the definition at the same level as `name`, `description` and `input_schema`. The request also needs code execution tool version `code_execution_20260120` or later.

```json
{
  "name": "query_database",
  "description": "Execute a SQL query against the database",
  "input_schema": {
    "type": "object",
    "properties": { "sql": { "type": "string" } },
    "required": ["sql"]
  },
  "allowed_callers": ["code_execution_20260120"]
}
```